The `thinking` parameter of the Claude Messages API controls adaptive thinking, in which Claude determines per request whether to think and for how long. Adaptive thinking is on by default. Sending `thinking: {"type": "disabled"}` turns it off, but only on models that accept that value. Where a model has thinking off by default, `{"type": "adaptive"}` turns it on, as in this Python SDK call:

```python
client = anthropic.Anthropic()

response = client.messages.create(
    model="claude-opus-5-6",
    max_tokens=16000,
    thinking={"type": "adaptive"},
    messages=[{"role": "user", "content": "Why can adding one month to a date fail?"}],
)
```